`speed: "fast"` turns on fast mode for Claude Fable 5.2 in Messages API requests on the Claude API, as it does for Claude Opus 5.5. Claude Fable 5.2 in fast mode costs $16 USD per million input tokens and $80 USD per million output tokens, against $8 USD and $40 USD for Claude Opus 5.5 in fast mode. Claude Mythos 5.2 supports fast mode in Messages API requests too, and its Claude API price equals Claude Fable 5.2's.